The tokens per minute rate limit of the Claude Messages API was replaced on November 20, 2024. Anthropic substituted new limits for it, one on input tokens per minute and one on output tokens per minute. Where the earlier limit referred to tokens in general, the replacements distinguished the tokens sent in from the tokens that come back out.